**As the Microsoft 365 admin, what's the proper check that my deployment of the Claude for Government Office add-in works? Is seeing the ribbon button enough?**

The **Claude** button shows that the deployment has reached a user, but the confirmation goes further. To confirm a deployment of Claude for Microsoft 365, which is in early access in Claude for Government, sign in as a user you assigned the add-in to. Then ask Claude a question about the open file, such as a workbook in Excel or a document in Word, and confirm that it answers. Allow for timing as well: a deployment can take up to 24 hours to reach every assigned user, and the Office application may need a restart.